**`linked_organization_spend_limit_reached` that raising a cap can't clear**

Normally a customer can answer `402 linked_organization_spend_limit_reached` by raising their spend cap for your app. Claude Platform OAuth linked billing (beta) has an exception while the app isn't live: a cap can't go above $50 USD. When the Claude API starts refusing requests with this code at $50 USD, the customer has no higher cap to set, and the refusal stays in place until the next month begins, measured in UTC.